Institutional knowledge becomes a bottleneck when a company's understanding of its brand is spread across scattered documents and held by a handful of senior staff, out of Claude's reach. Collecting all of it into guidelines that Claude is able to act on removes that bottleneck, according to the claim made on claude.com's marketplace for the Brand Voice plugin.